**Troubleshooting: an Agent Skill produces "tool not found" errors or cannot reach its files**

*Context.* An Agent Skill is a folder containing `SKILL.md` and optional supporting files that Claude reads on demand. This entry covers Skills that direct Claude to MCP (Model Context Protocol) tools and to bundled reference files.

*Symptom 1: "tool not found."* Search the Skill for bare tool names, such as a line reading "Use create_issue to create issues." With no server prefix, Claude might not locate the tool. The problem is especially likely when multiple MCP servers are available.

*Fix.* Rewrite every MCP tool mention as `ServerName:tool_name`. If the tool `create_issue` belongs to a server called `GitHub`, and `bigquery_schema` belongs to one called `BigQuery`, the corrected lines are:

```markdown
Use the GitHub:create_issue tool to create issues.
Use the BigQuery:bigquery_schema tool to retrieve table schemas.
```

Apply the qualified format always, including in Skills that mention only one tool.

*Symptom 2: trouble navigating to bundled files.* Claude moves through a Skill directory as a filesystem, so inspect how the paths are written. A Windows-style path like `reference\guide.md` should become `reference/guide.md`; all paths in a Skill use forward slashes. Also check nesting, since file references should be one level deep.

*Confirming the repair.* Rerun the Skill against real usage scenarios and test it with Haiku, Sonnet and Opus. Before the Skill is shared it should have at least three evaluations, and a request that triggered either symptom is a sensible candidate for one of them.